**I'm new on the support team. Claude Tag matched an escalation to an older ticket and left a draft reply in the thread. Can I just merge and send?**

Check first. Before you merge tickets, open the ticket that Claude Tag matched to the escalation. Before you send the reply, read the draft it wrote. Claude Tag flags likely duplicates and writes first responses while triaging the escalations channel, but merging and sending are steps it leaves to an agent like you. Once you have reviewed the draft, you send it from your team's support tool.